A real-estate startup feeds an agent stacks of floor-plan images and PDF brochures on its self-hosted Claude Managed Agents server. A developer wonders what happens when the conversation grows too heavy to send to the model, and whether a bigger allowance would help.

The allowance is `limits.max_model_request_bytes` (environment variable `CMA_LIMITS__MAX_MODEL_REQUEST_BYTES`), the most bytes of messages that a single model call can carry. Its default is `67108864`, or 64 MiB.

Oversized messages are first reduced by dropping images and PDFs, and then by summarizing. If the messages still don't fit after both steps, the session ends.

A higher value is appropriate only when calls go to a model gateway that accepts larger ones. Unless the startup uses such a gateway, the developer should not raise the limit.